**Our admin added Gong to Claude Tag this morning, but in the deal thread we've had going since last week Claude doesn't seem to use it. Do we have to start over in a new thread?**

You don't have to. In Claude Tag, new threads pick up a newly added connector like Gong on their own, but an existing thread doesn't do that automatically. In your older thread, ask Claude to use the service by name:

```text
@Claude use Gong to pull the call summaries for this deal
```

Starting a new thread also works and needs no special wording. Either way, the channel has to be one where the Gong connector is on.